**Q: I tested one Claude model on last week's inputs and another on this week's, with a slightly tweaked prompt. Can I compare the scores?**

Not fairly, because three things changed between those runs: the model, the inputs, and the prompt. When comparing Claude models in an eval, run every model on the same cases (inputs paired with expected answers) with the same prompt, so that the model is the only thing that changes from one run to the next. Claude Academy's demo, recorded in August 2026 for the fictional consultancy Meridian, did exactly this. It ran the same 50 reports through one prompt on Claude Haiku 4.5, Claude Sonnet 5, and Claude Opus 5.